`egress.clusterCIDRs` and `egress.cmaServer` accompany `egress.mode` when you want to keep the egress default from self-hosted Claude Managed Agents 0.14.0 and earlier on Kubernetes. Set the mode to `publicInternet` and supply both of the other settings, in every sandbox values file. The mode can't be skipped, because `helm upgrade` requires `egress.mode` for deployments that come from those releases.